The pull request workflow in Claude Managed Agents (beta) has three steps and uses two credentials:

1. The agent edits files in the repo mounted as a `github_repository` resource.
2. It pushes the branch through `bash`, and Anthropic's git proxy authenticates the push with the resource's `authorization_token`.
3. It calls the GitHub MCP tool `create_pull_request`, authenticated via the vault.

The vault, attached to the session with `vault_ids`, stores the GitHub MCP OAuth credential, which is distinct from the repo clone token.